Before writing a single prompt, a developer building a podcast show-notes generator on the Claude API set three rules: the fastest model only, a two-line prompt, and a tight cap on output. The notes arrive quickly and read flat, and nobody on the team knows whether better ones are possible.

The order of work was backwards. With Claude, prompt engineering comes first: build a prompt that works well with no constraints on the model or the prompt. Latency reduction, meaning shortening the time the model takes to process a prompt and generate its output, comes afterward. Cutting latency prematurely can keep a team from discovering what top performance looks like.

The developer should lift all three rules, refine the prompt until the show notes are good, and only then try a faster model, fewer tokens or streaming.